**Blocked channel patterns and the Team plan switch (Claude Tag)**

Blocked channel patterns are how a Team plan admin keeps Claude Tag, which runs `@Claude` in Slack, out of specific channels. They are needed because the Team plan's **Respond in channels** switch on the **Slack** page has no per-channel setting: it turns Claude on or off in the channels of every connected workspace at once. Add patterns for the channels Claude should stay out of.